**What exactly is the Claude Platform, and which models can I use on it?**

Anthropic presents the Claude Platform as the place to build frontier agents. In its description, the platform brings together four things designed to work with one another: frontier models, harnesses, context management and infrastructure.

The lineup lists four models, each with its own role as Anthropic describes it. Fable 5.1 is aimed at long-running agents, Opus 5.5 at agentic coding and enterprise work, Sonnet 5.5 at high-performance coding and agents, and Haiku 5.5 is the fastest and most cost-effective of the four.